An open-source maintainer sees a documentation bot uploading a large branch and calling a hosting provider with injected credentials. The maintainer freezes the bot and wants to know how many seconds of exposure remain.

On a self-hosted Claude Managed Agents server, network access winds down after a pause on these timings:

| Traffic | How long it can last |
| --- | --- |
| Git transfers through the server | About 10 seconds |
| Credentials sent by the egress gateway | 1 minute |
| Connections kept by the egress gateway | 2 minutes |

A short push can therefore finish, and gateway traffic to the provider can go on for a while. To end either kind of traffic sooner, the maintainer stops the sandbox, the container or pod where the session runs. A sandbox left running can also regain Git and gateway access when the agent is unpaused.